**No "Design system" option in my + menu in Claude. Why?**

Check your plan first. Design systems, which teach Claude your brand, are in beta on Pro, Max, Ultra, Team and Enterprise and aren't available on the Free plan. On Team and Enterprise plans, an owner controls the Design systems template and turns it on under Organization settings > Artifacts. That template starts switched off on Enterprise, so it is the first setting to check there. An Enterprise owner may also have limited design systems to some groups, which can leave the option missing from your menu.